An open-source maintainer worries that a status page listing only his own pull requests would miss the ones a teammate and an automated bot opened on the project's branches.

The project-artifact skill in anthropics/claude-plugins-official, which builds such pages from Claude Code, gathers open PRs with two GitHub CLI queries. One filters by author and the other by branch prefix:

```bash
gh pr list --repo <repo> --state open --author <author> \
  --json number,title,url,headRefName,isDraft,mergeable,reviewDecision,reviewRequests --limit 100
gh pr list --repo <repo> --state open --search "head:<prefix>" \
  --json number,title,url,headRefName,isDraft,mergeable,reviewDecision,reviewRequests --limit 100
```

The open PRs are the union of both results. The `head:<prefix>` search is the one that catches work opened by bots or teammates on the project's branches. A PR that both queries return is deduplicated by its number, so it appears once.